The README of the Clinical Trial Protocol skill in anthropics/healthcare lists an FDA Pre-Submission meeting among the steps required before proceeding with a clinical study. The form of that meeting depends on the intervention: it is a Q-Submission for medical devices and a Pre-IND meeting for drugs. A protocol generated by the skill does not substitute for either one.